For analytics workflows that are secure, governed and consistent across an organization, one Claude Marketplace listing proposes giving Claude the definitions a data team already manages. Those definitions are the team's metrics, context and permissions, and they reach Claude directly through a connection to Omni. The claim comes from Omni Analytics, whose listing puts it this way: "Your Omni semantic model becomes Claude's knowledge of your data."